**If I cancel a dream in Claude Managed Agents, the half-built output gets rolled back and removed, right?**

No, nothing is rolled back. A dream is the research preview job that reads a memory store and past session transcripts and writes a separate output memory store. When its status ends as `canceled`, or as `failed`, that output store stays exactly as it was, holding whatever the pipeline had written before it stopped. The contents are partial, and they are kept so that you can open the store and inspect how far the run got.

Removal is up to you. If the partial store is of no use, clean it up through the Memory Stores API, as you would any other memory store in your workspace.